A genealogy society wants decades of newsletters indexed by surname, and its treasurer asks for a cost before approving the job. The volunteer developer has been multiplying page totals by a guessed average, yet the issues range from photo spreads to tightly packed family trees.

Token counting, the Claude Platform feature for estimating tokens, fits this need, because it can be used to estimate the cost of specific PDFs. General figures give only a wide band: a page typically takes 1,500–3,000 text tokens depending on density, plus up to 1,568 visual tokens for its image on every model.

Running token counting on the real newsletters replaces the guess with estimates tied to those files. Standard Claude API pricing applies to the tokens, with no additional PDF fees.